The project lead for the Claude Agent SDK for Python has merged a larger change and wants the next release to carry a number she picks herself. The automatic path will not do this, since it responds to bumps of the bundled Claude Code CLI and increments the patch number. The manual release exists for cases that need a specific version number, such as minor or major bumps, or changes that are not CLI bumps.

To start one, she opens the anthropics/claude-agent-sdk-python repository on GitHub, goes to **Actions → Publish to PyPI** (the `publish.yml` workflow), and clicks **Run workflow**. She then enters the desired version with no leading `v`. For example, she types `0.2.0`, even though git tags in the project use the format `vX.Y.Z`.